**How Claude's OAuth discovery cache is keyed**

Claude's OAuth discovery cache, which stores an MCP server's protected resource metadata and authorization-server metadata, holds one entry per server URL. All Claude users who connect to the same URL share that single entry, so there is no per-user expiry to wait for after a metadata change. Distinct URLs cache independently: a staging server and a production server at different URLs each have their own entry.